**Q: For Claude on Google Cloud, the Anthropic managed option, where do the project and workspace go when I upload a file, and what do I authenticate with?**

Both identifiers belong in the URL path, and the bearer token is an access token printed by gcloud. The Upload File request (beta Files API) is:

```bash
curl https://claude.googleapis.com/v1/projects/$ANTHROPIC_GOOGLE_CLOUD_PROJECT/locations/global/workspaces/$ANTHROPIC_GOOGLE_CLOUD_WORKSPACE_ID/invoke/v1/files \
    -H 'Content-Type: multipart/form-data' \
    -H 'anthropic-version: 2026-10-21' \
    -H "Authorization: Bearer $(gcloud auth application-default print-access-token)" \
    -F 'file=@/path/to/file'
```

The project follows `/projects/`, the location segment is `global`, the workspace ID follows `/workspaces/`, and the path ends in `/invoke/v1/files`. Unlike the Claude Platform on AWS example, this one sends no `anthropic-workspace-id` header.